After an application runs the function Claude asked for, the output goes back in the conversation under one of two roles. Output sent as a string or as several `text` parts, linked by `tool_call_id`, uses the `tool` role, where Anthropic's OpenAI SDK compatibility layer disregards `name`. Output sent as a string under the `function` role has to come with a `name`; the layer requires the field to be there but pays no attention to what it says.